**Resuming an interrupted FASTQ download**

GEO downloads can be large: the paired-end RNA-Seq group of GSE110004 is estimated at about 87.4 GB. When such a transfer is cut off in the nextflow-development skill of Anthropic's bio-research plugin, the way to resume is to issue the original command a second time. This works because existing files are skipped automatically by `sra_geo_fetch.py download`, the skill's command for fetching FASTQ files.

```bash
python scripts/sra_geo_fetch.py download <GEO_ID> -o <OUTPUT_DIR>
```